Partners at a small law practice still pass around word-processing files saved in an old format. The firm's IT manager notices that when staff add these .doc files to Claude, the activity records show no sensitivity label, and he wonders whether the service failed.

In the Compliance API feed (GET `/v1/compliance/activities`), the `claude_file_text_extracted` activity describes the file's Microsoft Purview sensitivity labels in `purview_sensitivity_labels`. A `type` of `"unreadable"` tells him the cause lies in the file itself: no label could be read, for instance because the file is damaged or is in an older Office format such as .doc.

```json
"purview_sensitivity_labels": { "type": "unreadable" }
```

He should read this as "label unknown because of the file", which is different from `"not_checked"`, where the reason has nothing to do with the file's content.